Priya builds internal tools at a publishing house on a Claude Enterprise plan. Whenever she finishes a Claude Desktop add-on, she emails the file to the company's one Owner and waits days for it to be posted. She would rather post it herself.

Her add-ons are desktop extensions, which are local MCP servers packaged as `.mcpb` files. Two kinds of people can upload one for an organization: an Owner, or, on Enterprise plans, a member whose custom role sets **Libraries** to **Can manage**. With a custom role that has that setting, Priya can upload from **Organization settings > Connectors** without being an Owner, and members can install her extension from the directory in Claude Desktop. If the allowlist is on, the extension also has to be added to it. On a Team plan the custom-role route doesn't apply, so an Owner does the upload.